**Checking grant fit with /funder-and-grant-research**

`/funder-and-grant-research`, a Claude for Nonprofits skill used in Claude Cowork, can check whether an organization meets a funder's requirements before anyone puts time into an application. Share the request for proposals along with documents that describe your organization. Claude rates each requirement "Met", "Not met", or "Can't tell yet". For every requirement marked "Can't tell yet", share what's missing and ask Claude to check again.